**OAuth tokens for connectors in Claude for Government**

OAuth tokens for the built-in Microsoft 365 connector and for administrator-added connectors are kept on each user's device by Claude Desktop on Claude for Government. They are encrypted with the operating system's own mechanism: macOS Keychain on Mac and DPAPI on Windows. One kind of credential is handled another way. When a user signs in to a server that a plugin declares, that sign-in is stored differently, and on Windows and Linux it has no encryption.